After an owner adds or removes a group mapping in Claude for Government, existing users are checked again with no need for another sync from the identity provider. New seat tiers and roles may not show right away, since the process can run for hours when the directory is very large. The process is called a full reconciliation, and reconciliation passes are also how every push from the identity provider reaches the user list.